Writing the closing checklist for a plugin trial, a developer at a construction company lists a single task: switch the site-report plugin to `required` for the whole organization. He assumes the stronger value will also cover the trial crew, whose group is set to `available`.

It will not. In the Plugins API for Claude Enterprise organizations, a group's installation setting (its own rule for who can use the plugin) replaces the organization-wide value for that group's members rather than adding to it. The leftover `available` would keep the crew on `available`.

The checklist needs two tasks, in this order. Set the organization-wide value, then remove the group's setting:

```
DELETE /v1/organizations/plugins/{plugin_id}/installation_settings/{target}
```

`{target}` is the group's ID. After the removal, the group follows the organization again. Both requests need an Enterprise Admin API key with the `write:plugins` scope.